**A backstop after all the tuning is done**

Caching, token trimming, batch processing, effort changes and model choice all shape what a Claude Platform workload costs, and one control stands behind them as a last line: the workspace spend limit. Agent loops where a small number of runs turn out very expensive call for a second control alongside it. That control is a session budget in Claude Managed Agents, and for such loops both should be set.